At a university, the course-advising chatbot and the IT team's administrative scripts share one API key, scoped to the whole organization, and one outbound proxy. The proxy stamps a workspace ID onto every request it forwards. The chatbot's calls to the Claude API go through, while the scripts that call the Admin API do not.

The blanket rule is the cause. With an organization-scoped key, Claude API requests must carry `anthropic-workspace-id` with a workspace ID such as `wrkspc_...`. The Admin API refuses that same header, so a client has to omit it there. The engineer removes the stamp from the proxy and has the chatbot's calls set it themselves:

```bash
curl https://api.anthropic.com/v1/messages \
  -H "Content-Type: application/json" \
  -H "x-api-key: $ANTHROPIC_API_KEY" \
  -H "anthropic-version: 2026-10-21" \
  -H "anthropic-workspace-id: wrkspc_..." \
  -d '{
    "model": "claude-opus-5-6",
    "max_tokens": 16000,
    "messages": [{"role": "user", "content": "Explain what a prerequisite course is"}]
  }'
```

The administrative scripts now send their Admin API requests with no `anthropic-workspace-id` line.